Ravi, a help desk lead at a publishing house, deleted an editor from the Claude Enterprise member list on Monday. By Wednesday she was back. The house is winding down Claude Enterprise after moving to Claude Desktop on 3P, and he needs removals that stick.

A user removed only in Claude is added again the next time they log in with SSO (single sign-on), which explains the editor's return. What happens after removal from the identity provider (IdP) app depends on how users are provisioned. With SCIM, users removed from the IdP app are removed from Claude Enterprise automatically. With JIT (just-in-time provisioning), they stay in the member list until an admin removes them, so Ravi has to take that step in Claude himself, in addition to the IdP change.